A person who finds themselves signed out of their individual Claude plan, or of a second organization, may be seeing the result of an action taken in a Team or Enterprise organization they belong to. Because sessions and trusted devices are tied to the person's account, ending them affects every organization or individual plan that person uses. The beta feature that has this account-wide effect is "Sign out everywhere."